**Q: My chat UI has a "think harder" checkbox users can tick at any time. I'm on Claude Opus 5.6, which keeps old thinking blocks, so caching should survive that, yes?**

No, you're combining two separate rules. Claude Opus 5.6 does preserve previous-turn thinking blocks by default, but that only covers sending a regular user message while thinking is enabled. Toggling thinking on or off between requests invalidates the messages cache, the cached conversation history, on all models on the Claude API. Wiring the checkbox to the top-level `output_config.effort` instead doesn't help, because changing it behaves the same as changing thinking parameters. On Claude Opus 5.6, the cache-preserving way to change effort is a system message carrying `output_config`, behind the `mid-conversation-output-config-2026-07-01` beta header.